Explain by Scrimba, a plugin in the Claude marketplace, turns a requested topic into a narrated slideshow. According to Scrimba's listing, each slideshow is built live and uses four kinds of material: animations, diagrams, maths and code. The result is delivered at a scrimba.com link, and the listing describes that link as shareable.